An internal code-review bot at a software company is about to move to Claude Opus 5.6 on Amazon Bedrock. Its maintainer has a ticket to provision an Amazon S3 bucket, on the belief that running this model without stored prompts depends on having one.

The ticket is unnecessary. A customer that is eligible for Enterprise Frontier Safeguards on Amazon Bedrock can qualify for zero data retention for its own use of Claude Opus 5.6, and no S3 bucket is required for that. Eligibility alone shouldn't be treated as proof, though. Before relying on it, the maintainer confirms with AWS that zero data retention is on for the account.

Two cases differ. A customer that already has a bucket connected asks AWS whether the bucket receives Claude Opus 5.6 data. The Cyber Verification Program also has its own requirements.